Evidence that prompt caching worked comes back with the response, not from the request that asked for it. A Java developer testing a cached system prompt against the Claude API can send the request and log the two cache figures it reports:

```java
System.out.println("created: " + response.usage().cacheCreationInputTokens());
System.out.println("read: " + response.usage().cacheReadInputTokens());
```

One figure tracks cache creation and the other tracks cache reads. In the Claude Java SDK they are exposed by `cacheCreationInputTokens()` and `cacheReadInputTokens()`, both methods of the object that `response.usage()` returns.